**Decision guide: keeping multi-turn MCP connector conversations alive**

With the MCP connector, a beta feature of the Claude Messages API, Anthropic connects server-side to a remote MCP server so that Claude can call the tools hosted there. A remote server's tools can change while a conversation is under way. On four models this matters: Claude Opus 5.6, Claude Sonnet 5.6, Claude Fable 5.2 and Claude Mythos 5.2 treat a change in the server's tools as a history edit, and the following request can come back as a 400. Multi-turn code needs a defense, and the platform decides which one.

**On the Claude API or Claude Models on Google Cloud (Anthropic managed), pin the tool list.** Send the beta `mcp-client-2026-09-15` in place of the basic connector flag `mcp-client-2025-11-20`, and do so on all requests of the conversation. Assistant messages go back unmodified, including their `mcp_tool_listing` blocks. Logic that takes `content[0]` from a response must step over those blocks.

**On other platforms, drop the affected thinking.** The pinning beta is not offered there. Set `thinking.block_binding.prefix_mismatch_behavior` to `"drop_block"`, which requires the beta `thinking-binding-controls-2026-08-01` and works only where the platform offers that beta. The thinking blocks affected by the tool change are then dropped.

| Platform | Approach | Beta |
|---|---|---|
| Claude API | Pin tool list | `mcp-client-2026-09-15` |
| Claude Models on Google Cloud (Anthropic managed) | Pin tool list | `mcp-client-2026-09-15` |
| Elsewhere | `"drop_block"` | `thinking-binding-controls-2026-08-01`, where offered |